**Q: I just connected an MCP server to my agent. Do I need to touch the simple custom tool streaming loop, or will approvals for MCP tools flow through it? (Claude Managed Agents, Python)**

You need to extend it. The simple loop matches only `agent.custom_tool_use` events, so it never answers an approval pause for a built-in tool (`agent.tool_use`) or an MCP tool (`agent.mcp_tool_use`). Under the `auto` permission policy a call can pause for your approval, so add an `ask` branch for those tools. A paused call is answered with a confirmation event:

```python
{
    "type": "user.tool_confirmation",
    "tool_use_id": event.id,
    "result": "allow" if approved else "deny",
}
```

Here `approved` holds your user's decision. When nobody is watching the run, answer `deny`, and never answer `allow` to every paused call.